**Anatomy of the `/code-review` command file**

The code-review plugin in Anthropic's GitHub repository anthropics/claude-plugins-official defines its `/code-review` command in one Markdown file, `plugins/code-review/commands/code-review.md`. The file opens with frontmatter, a block of settings placed above the instructions:

```
---
allowed-tools: Bash(gh issue view:*), Bash(gh search:*), Bash(gh issue list:*), Bash(gh pr comment:*), Bash(gh pr diff:*), Bash(gh pr view:*), Bash(gh pr list:*), mcp__github_inline_comment__create_inline_comment
description: Code review a pull request
disable-model-invocation: false
---
```

Seven of the eight `allowed-tools` entries are GitHub CLI (`gh`) commands run through Bash. Three concern issues and search (`gh issue view`, `gh issue list`, `gh search`), and four concern pull requests (`gh pr comment`, `gh pr diff`, `gh pr view`, `gh pr list`). The instructions match this list: Claude is told to interact with GitHub through the gh CLI and not to use web fetch.

The eighth entry is the MCP tool `mcp__github_inline_comment__create_inline_comment`. It comes into play when the command runs with `--comment` and issues were found. Claude first writes a list of the comments it plans to leave, for its own check only, and never posts that list. It then calls the tool with `confirmed: true`, leaving a single comment per unique issue, and every comment must cite and link what it refers to, such as a CLAUDE.md guideline file.

Rules on tool use sit at the top of the body and bind every agent and subagent. They are to assume all tools are functional and will work without error, to make no test or exploratory calls, and to call a tool only when the task requires it. A note further down tells Claude to create a todo list before starting.